Historical Financial Analysis is step 1 of the Discounted Cash Flow (DCF) process in the initiating-coverage skill's valuation reference, part of Anthropic's financial-services repository. It calls for collecting 3-5 years of historical financials, analyzing past growth rates and margins, and identifying trends and cyclicality. Historical free cash flow (FCF) is calculated as follows, where D&A is depreciation and amortization, CapEx is capital expenditures and NWC is net working capital:

```
FCF = EBIT(1-Tax Rate) + D&A - CapEx - Change in NWC
```